A progress display that shows a summary growing word by word has nothing to draw on when Claude compacts a conversation over a stream. The summary isn't delivered in increments, so no `content_block_delta` event is sent. After any `ping` events, which may come before or in between, the client sees a start and a stop, and the finished `compaction` block is already inside the first. For on-demand compaction (Claude API beta, header `compact-2026-09-04`), those events are `content_block_start` and `content_block_stop`.